# Migration checklist: plugins leave beta in the Anthropic PHP SDK

Support for plugins and plugin marketplaces outside beta came to the Anthropic PHP SDK in version 1.21.0, dated 2026-12-14. The release also altered the beta surface, so existing beta callers have work to do even if they stay on the beta methods.

- [ ] **Header.** The beta plugins methods stopped sending `ce-plugins-2026-09-01`, because the API no longer needs that header. Remove any test that expects to see it.
- [ ] **Method name.** The beta method that writes a plugin's installation setting was renamed from `set` to `update`, matching its name outside beta. Change each call.
- [ ] **Error and details types.** The types for `plugin_name_taken`, `registration_pending`, `scan_failed`, `scan_pending`, `skill_name_taken` and `unsupported_charset` dropped their Beta prefix and left the beta namespace. Update imports and any code that names those types.
- [ ] **Setting targets.** An installation setting's target has no `organization_member` variant any more. Delete branches that build or handle it.
- [ ] **Scan reasons.** `content_scan.reason` became an enum with snake_case values in place of kebab-case ones. For instance, `credential-exposure` became `credential_exposure`. Give this item the most attention, since a comparison with an old string just stops matching and raises no error.

Teams that measure plugin use gained related data soon afterward. Version 1.22.0 (2026-12-16) put plugin IDs into organization plugin analytics. Version 1.23.0 (2026-12-18) extended other analytics: user analytics gained connector file upload and download counts, and the analytics users report gained each user's tagged request count.